CMEK's reach on Claude Platform has boundaries tied to when data was written and how it's held. Anthropic's key, not the customer's, encrypts existing data written before the customer's key takes effect. It also encrypts data that isn't at rest and data whose TTL (time to live) is shorter than 24 hours, such as cache. CMEK stands for customer-managed encryption keys.